Retrieval Augmented Generation (RAG) is a technique for improving the performance and efficiency of a Claude support chatbot that has to work with large amounts of static and dynamic context. It addresses three problems that can arise when all of that information is included in the prompt: costs run high, responses arrive more slowly, and requests reach the limits of the context window.